**Q: Setup for our Claude Platform MCP tunnel gets its token without trouble and is then forbidden. I've rechecked the issuer and JWKS three times. Am I looking in the wrong place?**

Yes. Issuer and JWKS problems are failure modes of the OIDC token exchange, and yours succeeded. For MCP tunnels on Claude Platform (research preview), a `403` from the Tunnels API after a successful exchange has two possible causes:

- The federation rule's scope doesn't include `workspace:manage_tunnels`.
- The rule's service account isn't a member of the tunnel's workspace.

Set the `workspace:manage_tunnels` scope on the rule and add the service account to the workspace that holds the tunnel. Either gap is enough to produce the `403`, so verify both before running setup again.